Which token should an app revoke to disconnect a person completely in signing in with Claude (beta)? Age matters: anything issued before the person's most recent sign-in with `offline_access` leaves the sign-in connection in place. The right choice is the connection's newest refresh token, or the access token issued alongside it. Sent as `token` in a revocation request, either one ends the connection and every access and refresh token that belongs to it.